**Comparing the Three Authentication Modes of the Denodo MCP Connector**

The Denodo MCP Connector, a Claude Desktop extension for Denodo Virtual DataPort databases, supports three authentication modes. They differ in what the user supplies and in how tokens are refreshed.

| Mode | What the user does | Token refresh |
|---|---|---|
| Basic Auth | Supplies a username and password | Not described in the marketplace listing |
| OAuth bearer token | Pastes a static JWT | Optional automatic refresh via a refresh token grant |
| OAuth Authorization Code flow | Logs in through a browser window that opens | Handled silently by the connector from then on |

Basic Auth is the only one of the three that is not an OAuth mode, and it rests on a username and password.

The two OAuth modes start differently. In bearer token mode, the credential is a static JWT (JSON Web Token) that the user pastes in. Automatic refresh is an option in this mode, and it works through a refresh token grant.

In the Authorization Code flow, the first step is a login. A browser window opens, the user signs in, and the connector takes care of refreshing tokens silently afterward. This mode uses PKCE (Proof Key for Code Exchange) for public clients. The listing mentions PKCE only in connection with the Authorization Code flow, and it mentions the pasted JWT only in connection with bearer token mode.